If a Claude agent's `wait` call comes back as `Error: Tool 'wait' not found`, or a similar message about an unknown tool, check whether the SDK's tool runner is driving the loop. That runner has no support for async tools, which let a slow call get an early `status: "running"` result and its real result afterward. Its tool functions have no means of producing such a running result either. The fix is a hand-written tool loop that sends requests straight to the Messages API.